**Q: I gave my `claude-opus-5-6` agent a `cancel_job` tool that takes a job ID. Where does Claude get that ID for work started asynchronously?**

From you. With async tools on the Claude Messages API, put whatever identifies the work into the `content` of the running result, the `tool_result` with `status: "running"`. Claude needs that value for any other tool of yours that accepts it.

```json
{ "type": "tool_result", "tool_use_id": "toolu_07", "status": "running", "content": "Training job j-881 is still running." }
```

When several calls run at once, repeat the ID in each late result, for example `Job j-881 finished.` That can help Claude tell which call the output belongs to.